"Claude now runs in `eu-central-1` for us," reads a slide that a developer drafted about her subtitle-generation tool. She wrote it after creating a bucket in that AWS region for her workspace's safety data, and the claim is wrong.

The bucket belongs to customer-owned storage, a feature of Enterprise Frontier Safeguards (EFS, in beta) that keeps a workspace's Sealed Safety Data in a bucket in your own cloud account. Its region decides one thing: where the cloud provider stores the objects in that bucket. Model inference runs where it did before, and the location where Anthropic processes your data stays the same as well. An accurate slide would say only that the bucket's objects are stored in `eu-central-1`.